**Add a Google Drive folder, Add a Google Drive file**

**Add a Google Drive folder** and **Add a Google Drive file** attach Drive items to a Cowork project on your computer. Open **Context** on the project's page, select **+**, and choose one. A folder can also be added when you create the project. The project keeps a link to each item, not a copy, and Claude opens them with Google Drive. Three conditions must hold: your organization deploys Claude Desktop with its own model provider, has turned on the project coordinator, and has set up the Google Drive connector.